**The empty `access_control.allow_cidrs` notice in Claude Code 2.1.329 (gateway)**

`access_control.allow_cidrs` is a gateway setting that triggers a start-up message while it is empty. Claude Code 2.1.329 (November 19, 2026) changed that message from a start-up warning to a notice shown at every start, and boxed it in text logs. The notice tells the operator never to expose the gateway to the public internet.